Parsing a file, drawing a chart, analyzing data, simulating a process, executing an algorithm, or working through math with large numbers, many steps, or precision-sensitive results are all tasks that benefit from real computation. So are prompts that explicitly say "run," "compute," or "execute." On supported models such as `claude-opus-5-6`, Claude weighs whether code would help and runs it for these requests when the Claude API call includes the code execution tool.